**I've always assumed smaller tasks are safer, so I open a fresh Claude Code session for each package when a refactor touches shared code. First `packages/shared/`, then `packages/api/`, then `packages/web/`. Good practice?**

For a single change that spans packages, one session is the better approach. When you split the work by package, Claude has to re-derive the decisions behind the change each time. Handing Claude Code the shared edit and its call sites together keeps the reasoning behind every edit consistent across the monorepo. In your case, describe the edit in `packages/shared/` and the updates it requires in `packages/api/` and `packages/web/` as one task. A session like that can run long and compact its context, so start in plan mode, where Claude writes the plan to a file that Claude Code re-injects after each compaction.